The `budget` of a session in Claude Managed Agents (beta) is a hard spending cap, supplied when the session is created. Its amount is expressed in cents: "500" is $5, not $500. A session whose spend reaches the cap pauses with `budget_reached`. It stays paused until the budget is either changed or removed, and either action allows the session to resume.